To get a task list in a Claude Code session whose task-tracking tools are off, as on models later than Opus 4.7, Sonnet 4.6, and Haiku 4.5 outside background and cloud sessions, choose one opt-in method. You can list the tools in `--tools`, remembering that built-in tools left out of that list become unavailable. You can name a single one, as in `claude --allowedTools TaskCreate`. Agent SDK users have equivalent `tools` and `allowedTools` options. Or set an environment variable at startup:

```bash
CLAUDE_CODE_ENABLE_TODO_TOOLS=1 claude
```